After a few hundred messages, the history that a screenwriter's brainstorming tool sends to Claude has grown very long, and the Rust developer behind it has started writing a routine to trim it by hand. Before finishing that routine, the developer should try compaction, a beta context-management feature of the Claude API.

In the Rust SDK (itself in beta), compaction takes two settings on the request: the beta header and the compaction edit. Setting the field does not add the header, so `add_beta()` is required. `MessageCreateParams` must come from the beta module, even though its name has no `Beta` prefix.

```rust
use anthropic::types::beta::messages::{
    BetaCompact20260112Edit, BetaContextManagementConfig, BetaMessageParam, MessageCreateParams,
};

let params = MessageCreateParams::new("claude-opus-5-6", [BetaMessageParam::user("Pitch a heist opening")], 16000)
    .add_beta("compact-2026-01-12")
    .context_management(BetaContextManagementConfig::new().add_edit(BetaCompact20260112Edit::new()));
let message = client.beta().messages().create(&params).await?;
```

The request goes through `client.beta().messages()`, which is the endpoint that accepts these beta types.